At a regional bakery chain, the Owner of the Claude Team organization adds the Microsoft link and immediately tries to test it, but the test won't run at all. Nobody on the Microsoft side has signed off yet.

That is the cause: the Microsoft 365 connector's permission check (**Test permissions**, on Team and Enterprise plans) can't run until the tenant, the company's organization in Microsoft Entra, has approved the connector. The Owner has two options. They can select **Approve in Microsoft Entra**, or select **Copy link** and send it to the Microsoft administrator. The connector uses two apps in the tenant, **M365 MCP Client for Claude** and **M365 MCP Server for Claude**, and this link covers both, so the administrator doesn't need a separate link for each.